**curl call for Download file content**

"Download file content" in the Claude Compliance API can be called from a shell with curl. The command puts the file ID in the URL, sets `anthropic-version` to `2026-10-21`, and passes a Compliance API key as a bearer token:

```bash
curl https://api.anthropic.com/v1/compliance/apps/chats/files/$CLAUDE_FILE_ID/content \
    -H 'anthropic-version: 2026-10-21' \
    -H "Authorization: Bearer $ANTHROPIC_COMPLIANCE_API_KEY"
```

`$CLAUDE_FILE_ID` holds a tagged file ID such as `claude_file_abc123`. The response is the binary content of that file.